**Can someone trace where a Claude Code request enters the AWS example for Claude apps gateway, and where the gateway actually runs?**

A Claude Code client opens an HTTPS connection to an internal Application Load Balancer. That load balancer sits in front of the gateway container. The container lives in private subnets and runs in one of two forms: as a service on Amazon ECS with AWS Fargate, or as a Deployment on Amazon EKS. At deploy time it pulls its image from an Amazon ECR repository that holds the gateway image. Once a request arrives, the gateway forwards it to Amazon Bedrock using its IAM role. This layout is an example for customer-managed infrastructure, meant to be adapted, and not a supported production deployment.